**How to check a bill with the MyBills AI plugin in Claude**

These steps apply to MyBills AI, the Claude marketplace plugin for household bills in India. Each user signs in with their own mobile number and sees only their own bills.

1. Say which bill is wanted. There are two ways to begin. One is to type the bill type or the company, for example Electricity, Water, Gas or Airtel Postpaid. The other is to attach a photo or a PDF of the bill.
2. Choose the company. A numbered list of companies appears, and the user picks theirs from it.
3. Send the number on the bill. This number is the one printed on the user's own bill.
4. Read the result. MyBills AI fetches the bill from the company that issued it and shows the amount, the due date and the name on the bill.
5. Follow the link if the bill is due. In that case the reply ends with a link that opens the bill on recip.to, the site where the payment is made.

The last step leaves the chat, because nothing is paid inside Claude. A user who types "Airtel Postpaid", selects the company and sends the number has looked the bill up but has not settled it. The payment itself happens on recip.to.